An app admin who can't find a user's **Connection ID** in the Claude Console still has a way to get the link removed: ask the user to do it. With Sign in with Claude, which is in beta, users can end an app's sign-in connection (the record of its lasting link to their Claude account) themselves. They go to claude.ai, open **Settings > Account**, and unlink the app under **External apps you signed in to with Claude**. This step is permanent, and it doesn't block the user from signing in to the app later or change their `sub` claim.